# Review notes on a runbook for attaching a CMEK key to a Claude Platform workspace

A teammate drafted this runbook for a customer-managed encryption key (CMEK) held in Google Cloud KMS:

```text
1. In the Claude Console, add the key under Encryption keys.
2. Select the workspace, choose the key, click Save.
3. If it's the wrong key, swap it later.
```

**Step 1 is too thin.** Spell it out: click **Add key**, supply a **Display name**, and, when prompted for a provider, choose **Google Cloud KMS** and **Continue**. Confirm that the key bears the **Organization label** from the dialog box, put the full resource name in **Key resource name**, and click **Add**.

**Step 2 stops early.** The workspace is chosen from the dropdown menu atop the Data retention page, and the key under **Encryption key**. After **Save**, a checkbox confirms you have read the CMEK documentation, followed by **Confirm**. Expect the message **Workspace settings updated.**

**Step 2 also misses a case.** Where the organization has legacy zero data retention (Legacy ZDR), **Encryption key** shows up only after **Standard data retention** is selected for the workspace, and **Save** is followed by clicking **Accept** on the data retention terms.

**Step 3 is wrong and must go.** An attached key stays with the workspace, with no option to detach or replace it. Add a warning that Anthropic can't recover protected data if the key is deleted.

**Add a closing check.** After the key takes effect, Anthropic's calls to it show up in the cloud provider's audit log. On Google Cloud, this requires Cloud KMS Data Access audit logs (Data Read and Data Write), which are off by default.